**An empty memory page and a locked toggle**

A Claude Desktop on third-party (3P) user who opens **Settings > Your Claude** and finds **Use memory in sessions** switched off, unchangeable, and marked "Your organization manages this setting." has not lost their notes, even though **Claude's memory** lists none. The notes are still stored on the device. These signs mean that the organization put `mcp__memory` in the `disabledBuiltinTools` key, and taking that entry out lets Claude use the existing notes again.